`memory`, `bash`, `text_editor`, `computer` and `browser` make up the Anthropic-schema tools of the Claude API. In that order, they cover scratchpad memory, shell commands, file editing, desktop control and browser control. Anthropic publishes each schema, but execution belongs to the application, exactly as with user-defined tools. The response contains a `tool_use` block, the application's code runs the operation, and the application sends back a `tool_result`.